**What goes in package.json for the TypeScript MCP weather server?**

*Q: I ran `npm init -y` for the MCP weather quickstart in TypeScript. What do I have to change in the generated package.json, and what does the build step actually do?*

Update it with the module type and a build script. The Model Context Protocol (MCP) TypeScript quickstart uses these settings:

```json
{
  "type": "module",
  "bin": {
    "weather": "./build/index.js"
  },
  "scripts": {
    "build": "tsc && node -e \"require('fs').chmodSync('build/index.js', '755')\""
  },
  "files": ["build"]
}
```

The `build` script does two things in order: it compiles the project with `tsc`, then runs a short Node.js command that sets mode 755 on `build/index.js`. That is the same file that the `weather` entry under `bin` points to, and `files` lists the `build` directory.